**Q: Getting a mix of 429s and 400s from the Zoom REST API. Fix for each?**

They have separate fixes in the common-fixes table of the partner-built Zoom plugin (anthropics/knowledge-work-plugins). A 429 is a rate limit error: check the request rate and implement throttling. A 400 validation error points at the request body: check its field formats against the docs. A validation response names the rejected fields in an `errors` array, as in this shortened example:

```json
{
  "code": 300,
  "message": "Validation Failed.",
  "errors": [
    {
      "field": "start_time",
      "message": "Invalid field."
    }
  ]
}
```

For `start_time`, the plugin's common-errors reference gives the format `yyyy-MM-ddTHH:mm:ssZ`. For 429 responses, it also recommends exponential backoff, and its sample retry code reads the `Retry-After` header.